**Decision guide: what binder-gauntlet does in five situations**

Binder-gauntlet, a skill in Anthropic's anthropics/life-sciences repository, tells Claude how to act on structure predictions for designed protein binders.

**Independent predictors are scarce.** Check A1 wants each complex re-predicted from sequence, over several seeds, by at least one predictor not used in design or scoring, preferably two (such as AF2-multimer, Boltz, Chai or Protenix/AF3-class). With just one, Claude adds seeds and labels section 1 of the validation dossier "single-predictor". With none, it states this and reports A2, A3, A5 and A9 from the design-time predictor, marked not independent.

**Confidence is high but the geometry is wrong.** Good ipTM, interface pAE or ipSAE does not rescue a prediction that disagrees with the designed pose. A1 also records DockQ, interface RMSD and binder RMSD, and counts a confident different pose as a failure.

**Predictors need to be combined.** Claude applies the consensus rule of A4, stated before looking at results and used uniformly. One example demands that each independent predictor, at least one of them held back from selection, reach DockQ ≥ 0.49 with interface confidence in the positive controls' range. Using the check to select designs ends its independence.

**The binder misbehaves without its target.** A2 folds it alone and requires pLDDT (a confidence score) > 80 and RMSD to the designed monomer ≲ 1–2 Å; BindCraft's filter is ≤ 3.5 Å bound-vs-unbound. Fold-on-binding designs are flagged explicitly. A8 co-folds two copies and flags a confident homodimer, especially one burying the binding face, because designed binders have turned out dimeric by SEC-MALS.

**The design overlaps the natural partner's site.** A5 superposes the partner's complex onto the predicted design complex, reports steric clash and the fraction of the partner's footprint covered, and returns "predicted blocker: yes/no". Overlap alone is weaker than clash.